**I've been reading through Anthropic's claude-for-manufacturing plugin. My understanding is that the variant manifest says nothing about whether a criterion should be minimized or whether a design meets its requirements, and that the report skill gets this elsewhere. Is that right?**

Yes. The variant manifest is the table of design variants and measured properties that `design-space-explore` hands to `trade-study-report`. Under that contract, the consuming skill loads two further things separately, along with the trade study matrix that holds criteria, weights and scores. One is criterion direction, given per criterion, which says whether lower or higher values are better. The other is constraint compliance, meaning whether an option satisfies the hard requirements. Neither item is carried in the manifest itself.